A developer-relations writer runs a documentation bot whose prose is sound but whose code samples sometimes come from the wrong vendor's library. She wonders whether automated grading would notice. The Claude Cookbook's retrieval augmented generation (RAG) guide from July 2, 2024 recorded such a case in its end-to-end evaluation, where a judge model compares each generated answer with a reference answer.

The question was how to specify the Anthropic API key. The generated answer had the general concept right, and its Python example was accurate. Its TypeScript example, however, used OpenAI's SDK syntax instead of Anthropic's. Claude 3.5 Sonnet, the judge in that run, marked the whole answer incorrect, explaining that wrong SDK usage could be very misleading for developers. The writer can set up the same kind of judge and read its explanations for code errors in her bot's samples.